**Our backend is mostly shell scripts that call the Claude API with cURL. Does that rule out message threads?**

No. Message threads, a beta feature that keeps a conversation on the server briefly so that later requests carry only new messages, work without the SDK's thread helper. The feature comes down to one body field and one header on a Messages API request. Put `"thread": {"type": "create"}` in the first request body, and put `"thread": {"type": "continue", "previous_message_id": "<previous id>"}` in each later one. Send `message-threads-2026-08-12` in the `anthropic-beta` header on every request of the thread, including each continue request. The CLI and an ordinary SDK request can set the `thread` field in the same way.